**Decision guide: wait, switch admins, or write to support after a Refresh**

An AWS account, Google Cloud project, or Azure subscription that is linked in Anthropic's Verification Portal can be refreshed with the **Refresh** button. Sometimes the refresh ends without linking a Claude Platform organization. Two different messages report this outcome, and each calls for its own response, so read the wording before acting.

*Does the message say that nothing was found?* The full text is “No Claude Platform organization was found for this account”. Ask yourself when the Claude Platform organization was created. If the answer is recently, let a few minutes pass and click **Refresh** once more. This retry is the remedy for a newly created organization specifically.

*Does the message say that the organization is already managed?* The full text is “The Claude Platform organization on this account is already managed under another Verification Portal profile”. Here the portal did find an organization, and a different profile manages it. You have two options, and either is valid:

- Sign in as an admin of that Claude Platform organization.
- Contact Anthropic support.

| Key words in the message | Condition | Action |
| --- | --- | --- |
| “No Claude Platform organization was found” | You created the organization recently | Click **Refresh** again in a few minutes |
| “already managed under another Verification Portal profile” | None | Sign in as that organization's admin, or contact Anthropic support |

A third message, “Couldn’t verify access”, can also follow a refresh, but it concerns the access granted in your cloud. Its fix is to grant that access again, and the account stays linked in the meantime.